**Q: I've done a few SDK integrations, so let me sanity-check this. Once my Android app has its token for the Zoom Video SDK, I set up the SDK and my main listeners, and only then join. Is that what the Zoom plugin for Claude recommends?**

That matches its operational sequence. The partner-built Zoom plugin in Anthropic's `knowledge-work-plugins` repository gives step 2 of its Android Lifecycle Workflow as "Initialize SDK and register core listeners." It comes after the token request (step 1) and before joining the session (step 3), so the core listeners are registered ahead of the join.

The flowchart on the same page orders things slightly differently: it shows "Bind event listeners" as a stage after "Join session".